`f.filename`, on an entry listed for a Claude Managed Agents session, is untrusted and should not serve as a local path when you download the file. Python code should name the saved copy after the file ID and place it in a directory created for that session. The filename can still be printed so a reader knows which output was saved.

```python
import os

out_dir = os.path.join("session_files", session.id)
os.makedirs(out_dir, exist_ok=True)

out_path = os.path.join(out_dir, f.id)
client.beta.files.download(f.id).write_to_file(out_path)
print(f"Saved {f.filename} to {out_path}")
```